Visual Studio Code acts as an MCP host, the application that manages connections in the Model Context Protocol (MCP). When it establishes a connection to the Sentry MCP server, the Visual Studio Code runtime instantiates an MCP client object that maintains this connection. If Visual Studio Code later connects to another server, such as the local filesystem server, the runtime instantiates an additional MCP client object to maintain the second connection.